**Q: Suppose I can't make the model any faster. Can I at least make my Claude API app feel less slow?**

Yes, interface design can reduce the perceived wait while the model is working. Stream replies so that text appears as it is generated. Before the reply is ready, show that something is happening: a thinking summary, progress updates or the tool that is currently running. Long conversations need one more step. Compaction summarizes the conversation, and a turn can stall waiting on that summary, so compact in the background where no turn has to wait on it.